The Kolena connector for Claude goes beyond tools for building and running document-review Agents and includes four for accounts and usage:

```
kolena_list_accounts
kolena_list_workspaces
kolena_get_billing_summary
kolena_list_usage_records
```

Three of them are list tools, for accounts, workspaces and usage records. The remaining one gets a billing summary.